# Finding the simulator after asking a project to test an app

After you ask Claude in a project to test an iOS app through Remote Control on your Mac, the testing happens in a separate session that shows up in the conversation. Claude Code Desktop calls that session a thread, and clicking it is how you watch the app. When no simulated device is in view there, the thread header's **⋯** menu has an **iOS Simulator** item to select. This flow needs Claude Desktop v19.28495.0 or newer, and the iOS Simulator pane is a macOS public beta.